# Channels or MCP events: letting Claude Code react to outside activity

Claude Code has two ways for a Model Context Protocol (MCP) server to prompt Claude when something happens elsewhere.

**Choose a channel when the server should push messages into your session.** A channel is an MCP server that delivers messages directly, so Claude can respond to CI results, monitoring alerts, or chat messages. Officially supported channels exist, and you can build your own. One protocol limit applies on the v2 MCP runtime outside compatibility mode: a channel server that negotiates revision 2026-07-28 can't deliver channel messages and isn't registered as a channel. Setting `MCP_PROTOCOL_NEGOTIATION` to `legacy` holds it on the earlier handshake.

**Choose MCP events when Claude should wait for one named event.** With this public beta feature, which may change and needs Claude Code v2.1.345 or later plus `CLAUDE_CODE_EXPERIMENTAL_MCP_EVENTS=1`, you ask Claude what it can subscribe to, name an event (`Subscribe to build.finished for the main branch`), and approve the permission prompt. Claude starts working when the event arrives.

Events are an option only with all of the following:

- a Pro, Max, or Ultra plan through a claude.ai sign-in
- a local, interactive terminal session without Code Mode
- feature-flag fetching on and no LLM gateway
- a model with auto mode support
- a permission mode that allows subscribing, which excludes modes such as `bypassPermissions` and `dontAsk`

An event can hold prompt-injection text from other people, and Claude can act on it unattended with your current permissions, so limit subscriptions to trusted servers.

**If you want both,** note that `legacy` also stops Claude Code from asking your other servers about revision 2026-07-28, and events require an HTTP or stdio server on that revision (claude.ai connectors aren't supported yet).